The draft email asks for full read and write access to a client's whole bucket. Its author builds a specification checker for architecture firms with Claude on Amazon Bedrock, and one firm is keeping retained conversations in its own storage under its own key.

Far less access is called for. Under Enterprise Frontier Safeguards (EFS), when the end customer (the firm) holds the S3 bucket and KMS key, it grants the AWS role of the platform (the checker's vendor) enough access to save the bucket on the firm's Bedrock project. The email should request these permissions:

| Resource | Actions |
| --- | --- |
| `amazon-bedrock-retention-storage-validation/*` only | `s3:GetObject`, `s3:PutObject` |
| The KMS key | `kms:GenerateDataKey`, `kms:Decrypt` |

The S3 permissions cover only that validation path. With the grant in place, the vendor can carry out the later onboarding step that saves the bucket and key on the project.